**"The encryption key couldn't be added" on claude.ai**

*I clicked Add on claude.ai to register our key and all I got was "The encryption key couldn't be added." What does that actually tell me?*

It tells you that the check on your customer-managed encryption key (CMEK) failed. **Add** on claude.ai runs the same check as **Verify** in the Claude Console and the Admin API's validate call, so look through the verification failure causes for your key provider. On AWS KMS, examples are a wrong organization ID in the `org_uuid` condition or access granted through IAM instead of the key policy. On Google Cloud KMS, look for a wrong organization label or a disabled primary key version. On Azure Key Vault, candidates include a wrong organization tag or a role assignment not yet in effect.